**Briefing: Who Runs and Who Approves External Tools in Claude Managed Agents**

An agent in Claude Managed Agents can go beyond its prebuilt toolset with custom tools or MCP tools. The two differ in who executes a call and who can stop it.

*Execution.* A custom tool has the shape `{"type":"custom", name, description, input_schema}` and runs on the client. The session reports `agent.custom_tool_use` and idles with `requires_action`; the client performs the work and returns `user.custom_tool_result`, quoting the `custom_tool_use_id`. MCP tools are server-executed and are attached with `{"type":"mcp_toolset","mcp_server_name":"…"}`, where the name refers to an entry in the agent's `mcp_servers`.

*Approval.* Permission policies, the settings that decide whether a call needs confirmation, apply to the agent toolset and the MCP toolset only. Gating a custom tool is the developer's job. Of the three policy types, `always_allow` runs without confirmation and is the agent toolset's default. `always_ask` waits for a `user.tool_confirmation` and is the MCP toolset's default, which keeps new MCP tools from running unapproved. The third, `auto`, is never in effect unless someone sets it.

*Caution on `auto`.* With `{"type":"auto"}`, the server assesses every call using the tool, its input and the session so far. It may execute the call, pause for approval the way `always_ask` does, or refuse it, in which case the agent receives an error tool result and the client has no override. This is not a human checkpoint: calls considered safe go ahead unseen. Tools that a person has to review belong on `always_ask`.

*Design.* For custom tools, the `cma-primitives.md` inventory in Anthropic's launch-your-agent repository recommends very detailed descriptions, related operations gathered under one tool with an `action` parameter, namespaced tool names, and output limited to high-signal content.